An Apple App Store subscription to Claude Pro, Max, or Ultra is neither canceled nor refunded when the personal Claude account migrates to a Team or Enterprise organization. Apple doesn't let third parties cancel subscriptions, so the subscriber has to do it in their Apple ID settings. Any refund must be requested from Apple. Without that cancellation, Apple continues billing even once the personal account has closed.